Background checks, church campuses, the current organization, households, search and tabs each have one tool named after them among the people tools of a Claude connection for ministry data. The identifiers are `people_background_checks`, `people_church_campuses`, `people_current_organization`, `people_households`, `people_search` and `people_tabs`. All six appear in the Claude marketplace listing called Planning Center.